A pet-food company advertises on search engines, social apps and two retail marketplaces. Its growth lead, Devon, needs to know whether one tool can see all of those accounts before he bothers to set it up.

The marketplace listing for the Claude plugin Adspirer Marketing Analytics & Attribution names the sources it reads. The ad platforms are Google Ads, Microsoft Advertising (Bing Ads), Meta Ads (Facebook and Instagram), TikTok Ads, LinkedIn Ads, Amazon Ads, ChatGPT Ads and Walmart Connect. On the measurement side it reads Google Analytics (GA4), Google Search Console and Google Tag Manager.

Devon can check his own channels against that list. His Google, Bing, Instagram, TikTok, Amazon and Walmart advertising all appear on it, as does his GA4 data. Access to each of them is read-only.